# Porting the Linked billing refresh sample between languages

Anthropic's full refresh sample for Linked billing (Claude Platform OAuth, a Beta Service) renews a customer's OAuth tokens. Its identifiers differ by language, which matters when a team moves the code or reads another service's records.

| Python | TypeScript | Go | Java, PHP | C# |
| --- | --- | --- | --- | --- |
| `refresh_connection()` | `refreshConnection()` | `refreshConnection()` | `refreshConnection()` | `Connections.RefreshConnection()` |
| `RefreshOnHoldError` | `RefreshOnHoldError` | `RefreshOnHoldError` | `RefreshOnHoldException` | `RefreshOnHoldException` |
| `on_hold` | `onHold` | `OnHold` | `onHold` | `OnHold` |
| `hold_reason` | `holdReason` | `HoldReason` | `holdReason` | `HoldReason` |
| `new_tokens` | `newTokens` | `NewTokens` | `newTokens` | `NewTokens` |
| `load_tokens()` | `loadTokens()` | `loadTokens()` | `loadTokens()` | `LoadTokens()` |
| `save_tokens()` | `saveTokens()` | `saveTokens()` | `saveTokens()` | `SaveTokens()` |

## Behavior that a port must preserve

1. A lock for each customer lasts from the read of the stored tokens until the new ones are stored.
2. The hold flag is set on the stored tokens before the refresh token leaves the process, which stops a crash from leading to a second send.
3. The hold error is raised when the refresh token must not be sent again, and again on each later call for that customer. The stored record keeps the flag and the reason, so you can see afterward why the hold was set.
4. A failed write to the secret store triggers another write, never another refresh. If the function fails for that reason alone, the error's new-tokens field carries the tokens to store.

## Work that no language version does for you

You implement the load and save functions for your own secret store. The built-in lock doesn't reach other replicas, so add one that they all share. A `429` or a `503` refusal (one with a `retry-after` header and top-level `"type": "error"`) is reported as an error, so the wait and resend are yours. Pausing other customers' refreshes on every replica after a lost refresh is also yours.